Porting a message loop between the two Claude Agent SDK languages means changing how content blocks are reached. Python code reads `message.content` with no extra step. TypeScript code reads `message.message.content`, with the word repeated because the outer object holds the Claude API message inside it. That outer TypeScript wrapper type is `SDKAssistantMessage`.